**Plain-language edits described by cold-start-interview**

The cold-start-interview skill sets up Anthropic's product-legal plugin, found in the claude-for-legal repository, by writing a practice profile that holds the user's legal review settings. Its closing note explains that the profile can be changed by asking in ordinary words. The note gives two example phrasings, "update my playbook to prefer X" and "change my escalation threshold to Y", and says the relevant skill will write the change. According to the note, the user can always make such a request.